**Q: Product thumbnails on another host show as broken images in my MCP app widget. How do I get them to display?**

Deliver them from the server as inline data. The `build-mcp-app` skill in the `mcp-server-dev` plugin (anthropics/claude-plugins-official) gives two causes for a broken external `<img src>` in the widget's iframe: the `img-src` rule of its Content-Security-Policy (CSP), and referrer hotlink blocking. The recommended fix is to fetch the image server-side and inline it as a `data:` URL in the tool result payload. The widget then receives the image along with the rest of its data when the host pipes the tool's return value in and `app.ontoolresult` fires.